A no-extra-cost result, meaning the best configuration at no more than today's cost, belongs beside any faster and more expensive configuration in a Claude API latency report. It shows what the changes deliver with no money added, and the gap between the two results is what the extra dollars buy. A report that opens with the paid lever (a change that costs money) and omits this result hides the contribution of every other change. Each of the two results lists seconds, quality, cost per task and how many runs stand behind it.